**Q: `claude-mythos-preview`: is there a shutdown date, and is there a shorter alias I should be using?**

There is no date yet and no alias. Claude Mythos Preview is deprecated, but its retirement date is still to be announced, and `claude-mythos-preview` is its only ID. That deprecated status applies to the Claude API, Claude Platform on AWS, Claude Models on Google Cloud (Anthropic managed) and Microsoft Foundry, while Amazon Bedrock and Claude Models on Google Cloud (Google managed) set their own schedules. Its successor is Claude Mythos 5.2 (`claude-mythos-5-2`), which is for verified organizations only. An organization that isn't verified should use Claude Fable 5.2 (`claude-fable-5-2`) instead.